**How to Use the Remember Plugin in Claude Code**

Remember carries memory from one Claude Code session to the next. Most of its work needs no action from the user, and two features are available for those who want more control.

**1. Install the plugin.** Installation adds two hooks to Claude Code, SessionStart and PostToolUse. A hook is code that runs when a particular event occurs. Both hooks run automatically in the background, so sessions are saved and restored from then on with no manual intervention.

**2. Work as usual.** Remember captures each session and compresses it through Claude Haiku into tiered daily logs.

**3. Define an identity file if you want one.** The plugin lets you set up a persistent identity file so that Claude maintains a consistent personality and consistent conventions across sessions. This step is optional.

**4. Save a handoff before you stop.** Run the plugin's slash command before ending a session:

```
/remember
```

The command creates a concise handoff document for the next session. It records the current state of the project, the next steps and important context.

**5. Start a new session.** Remember reloads context at the start. The plugin's marketplace listing says that Claude will already have context from your previous work, such as which files you changed, what you decided and where you left off.